A second-year nursing student types lecture notes on her tablet, scribbles diagrams by hand, and records the occasional seminar. Before finals she wonders whether any app can turn that pile into practice material without her rewriting it all.

Notability is built for this kind of capture. It is a digital note-taking app, made by a North American software startup, where millions of students and professionals record ideas through handwriting, typing and audio recording. On top of the notes sits Notability Learn, the app's AI study layer. Learn uses Claude, Anthropic's AI model, to turn a student's own notes into three outputs: flashcards, quizzes and summaries. For the nursing student, that means the material she reviews comes from what she wrote or recorded in class, not from outside review sheets that may not match what was taught.